`anthropic-version` is a request header accepted by the Claude API's List RBAC Groups endpoint, `GET /v1/organizations/rbac_groups`. Its type is string and it is optional. The endpoint belongs to the beta organization API and can be called only by Claude Enterprise organizations. The example request in the Claude API reference sets the header to `2026-10-21`:

```bash
curl https://api.anthropic.com/v1/organizations/rbac_groups \
    -H 'anthropic-version: 2026-10-21' \
    -H "Authorization: Bearer $ANTHROPIC_API_KEY"
```